**Where in the telemetry destination list do I find trace settings and the most recent delivery error?**

They sit in two separate nested objects on each destination returned by the Claude API's beta `GET /v1/organizations/telemetry_destinations` endpoint. In the sample response, `traces` holds `content_mode` (for example `"metadata_only"`), `enabled`, `endpoint_url` and `max_content_bytes`. The error and success fields are under `delivery_health.traces`, which holds `last_error`, `last_error_at` and `last_success_at`. Both objects are named `traces`, so check which path your code reads.

```json
"delivery_health": {
  "traces": {
    "last_error": "last_error",
    "last_error_at": "2019-12-27T18:11:19.117Z",
    "last_success_at": "2019-12-27T18:11:19.117Z"
  }
},
"traces": {
  "content_mode": "metadata_only",
  "enabled": true,
  "endpoint_url": "endpoint_url",
  "max_content_bytes": 0
}
```